**Typed `/hepl` in the terminal. Did Claude Code run anything?**

On v2.1.236 and later, nothing ran. In an interactive terminal session, when the `/` name you submit matches no command available in that session, Claude Code only reports the name back:

```text
Unknown command: /hepl. Did you mean /help?
```

The suggestion is the nearest command name or alias among those the command menu lists in your current session. If no entry comes close, you get no "Did you mean" part, and the message stops right after the name you typed. On versions before v2.1.236, pressing `Enter` while the menu showed a near match ran that match, so `/hepl` would have run `/help`.